**Error catalogue: two 400 responses triggered by advisor cost controls**

Both entries concern the beta advisor tool (`advisor_20260301`) on the Claude Messages API, which lets an executor model consult an advisor model. Each error can appear just after a change meant to manage spending.

**Entry 1: the failure follows an edit to the tool's `max_tokens`**

*Cause:* the value exceeds the advisor model's own output cap. One route to this mistake is multiplying the cap by the expected number of consults, as if it were a pool. Calls in a request share nothing, and each gets the full value independently.

*Fix:* choose a per-call value from the minimum of 1024 up to the advisor model's output cap. The recommended start is 2048:

```json
{"type": "advisor_20260301", "name": "advisor", "model": "claude-opus-5-6", "max_tokens": 2048}
```

On Anthropic's hard reasoning benchmark, that setting cut mean output about 7x, to ~630 to 840 tokens, with no detectable quality loss. A cap of 1024 cut it about 10x, to ~370 to 480 tokens. With n = 40 per configuration, accuracy differences were within noise, so confirm the value on your workload.

**Entry 2: the failure follows removal of the advisor from `tools`**

*Cause:* the request also returns earlier thinking blocks, and taking the tool away mid-conversation can then produce a 400.

*Fix:* set `prefix_mismatch_behavior` to `"drop_block"`.

*What to keep:* the budgeting pattern itself is correct. Count advisor calls in your client and drop the tool at your limit. Deleting old `advisor_tool_result` blocks from the history is unnecessary.